The bearer value differs by platform when a developer creates a Claude user profile with curl. On the direct Claude API it is the Anthropic API key, but on Google Cloud (Anthropic managed) it is a Google access token. The header name, `Authorization`, is the same in both cases. For the beta Create User Profile call on Google Cloud, the token comes from running the `gcloud` command `auth application-default print-access-token` inline:

```bash
-H "Authorization: Bearer $(gcloud auth application-default print-access-token)"
```